Limiting Claude to particular Salesforce objects and fields is done inside Salesforce itself. Claude Tag connects through an app that runs as a dedicated integration user, so that user's access is the thing to scope. Starting read-only is the recommendation. The tool for drawing the boundary is a Permission Set, limited to the objects and fields Claude should reach and assigned to the integration user.